**Running a plugin skill from TypeScript**

*I'm new to the Claude Agent SDK and working in TypeScript. I have a folder `./my-plugin` with a `greet` skill in it. Could someone show me the smallest program that runs it and prints the answer?*

Import `query` from `@anthropic-ai/claude-agent-sdk`, list the folder in `options.plugins`, and send the namespaced skill name as the prompt:

```typescript
import { query } from "@anthropic-ai/claude-agent-sdk";

for await (const message of query({
  prompt: "/my-plugin:greet",
  options: {
    plugins: [{ type: "local", path: "./my-plugin" }]
  }
})) {
  if (message.type === "assistant") {
    console.log(message.message.content);
  }
}
```

The `for await` loop receives each message of the session. Claude's reply arrives in messages whose `type` is `"assistant"`, and the content sits at `message.message.content`. The plugin's `type` has to be `"local"`, which is the only value the SDK accepts.